A postdoc in a dementia lab has just connected bioRxiv in Claude and is staring at an empty chat box, unsure what to ask.

Claude's bioRxiv connector, which searches the bioRxiv and medRxiv preprint servers, has three typical uses. Literature monitoring keeps him current before formal publication: "Find all neuroscience preprints posted in the last 30 days related to Alzheimer's disease". Publication tracking shows which preprints reached peer-reviewed journals: "Which bioRxiv preprints have been published in Nature journals in the past 6 months?" Funding agency output monitoring finds a funder's preprints by ROR ID, the identifier the connector uses for funding organizations, and follows what became of them: "Show me bioRxiv preprints funded by the Wellcome Trust and track their publication outcomes". He starts with the Alzheimer's prompt for his next lab meeting and notes on his slides that the results are preprints without peer review.